**The `diagnostics` response field (beta Messages API)**

`diagnostics` is a field of the message returned by Claude Platform's beta Messages API (`POST /v1/messages`), and it holds request-level diagnostics. Its value is a `BetaDiagnostics` object or `null`. Two situations produce `null`: the request did not supply `diagnostics`, or the request supplied it and the API detected no prompt-cache divergence. A `null` value alone therefore doesn't tell these cases apart, and the caller has to know whether the request included `diagnostics`.